**Delivering provider settings to Claude Desktop on 3P**

An administrator who doesn't want to enter connection settings inside the app has three other places to set them for Claude Desktop on 3P (third-party inference): mobile device management (MDM), a bootstrap server, and the Enterprise Admin Console. Together with in-app configuration, these make up the four supported routes for setting up Claude Models on Google Cloud (Anthropic managed), the Anthropic-operated Claude API billed through Google Cloud.